Updating one specific plugin marketplace in Claude Code can fail with a hint that sends you to your admin. This happens when the marketplace, meaning a catalog of installable plugins, was filled in advance by an operator using `CLAUDE_CODE_PLUGIN_SEED_DIR`. Suppose you run the following against such a catalog:

```shell
claude plugin marketplace update <name>
```

Claude Code doesn't perform the update, and the failure text reads `Marketplace '<name>' is seed-managed (<dir>)`.